A campground booking site answers emails with Claude Opus 4.8 and writes site descriptions with Claude Opus 5. To estimate what consolidating on Claude Fable 5.2 would cost, the developer starts building two separate starting-price calculations.

One is enough, because the two Claude Opus models are priced alike:

| Per million tokens (USD) | Claude Opus 4.8 and Claude Opus 5 | Claude Fable 5.2 |
|---|---|---|
| Input | $5 | $8 |
| Output | $25 | $40 |
| Prompt cache reads | $0.50 | $0.20 |

The developer can add up the token counts of both services and price them with the same column. The $0.50 cache-read figure belongs to those two models specifically: cache-read prices differ by model, and Claude Fable 5.2 charges less for them while charging more for input and output.